# Routing aliases and compaction near 200K tokens

A routing alias, or any other model ID that sessions don't recognize, can be involved when sessions in Claude Desktop on third-party (3P) compact (summarize the conversation to shorten it) near 200K tokens. If the model accepts more, declare a larger window. The user must then relaunch Claude Desktop and start a new session. Where `supports1m` is already set or the model is already marked, check that the LLM gateway accepts the header value.